With `agent_identity.actor.enabled` at its default of `true`, a self-hosted Claude Managed Agents server adds `actor_sub` and `actor_iss` to the agent token of a tool call. `actor_sub` carries the subject of the caller that created the session. `actor_iss` carries the `issuer_url` of the `auth.issuers` entry, the OpenID Connect issuer, through which that caller signed in. The claims identify the session's creator, and neither one shows that this caller approved the tool call.